Sending the complete history stays the right behavior even when the next request in a conversation goes to a different model than the last one did. This applies to Messages API setups that include Claude Haiku 5.5. The caveat is that the conversation's reasoning does not survive every such change; some drop it. The components to review during migration are routers and fallbacks, which cause these model switches.